To find a Zoom Video SDK recording that Zoom has uploaded to a customer's S3 bucket, one looks inside `cmr/byos`, descends through the year, month and day folders, opens the folder named by a GUID, and reaches `cmr_byos`. Written out in full, the location is:

```
Buckets/{bucketName}/cmr/byos/{YYYY}/{MM}/{DD}/{GUID}/cmr_byos/
```

The Zoom plugin for Claude gives this as the storage path for recordings made with BYOS, Zoom's Bring Your Own Storage feature.